**The user filled in the form that an MCP task asked for. How do I send the answer back?**

Send a `tasks/update` request. In the example flow of SEP-2663, the MCP Tasks Extension proposal created 2026-04-27, the server's question arrived in the `inputRequests` field of a `tasks/get` response under the key `name`, so the client answers under that same key in `inputResponses`:

```json
{
  "jsonrpc": "2.0",
  "id": 6,
  "method": "tasks/update",
  "params": {
    "taskId": "786512e2-9e0d-44bd-8f29-789f320fe840",
    "inputResponses": {
      "name": {
        "action": "accept",
        "content": {
          "input": "Luca"
        }
      }
    }
  }
}
```

The `taskId` identifies the task being answered. When this goes over Streamable HTTP, the client MUST also put that task ID in the `Mcp-Name` header.